The warehouse-robotics team moved its fleet telemetry to a new hostname, and Claude has to query both the old and new addresses from Slack with the same token. A developer drafts a change that contains only the two hostnames.

That draft is missing the token. It is stored as a credential in a Claude Tag Bundle, a place that holds credentials for outside services. In the Claude Tag API (beta, Claude Enterprise organizations only), some credential updates must send the secret in the same request, and adding a host is one of them.

No response from the API holds the secret, so the developer takes the token from the team's own copy and sends it in the `auth` object. The hosts list must name both addresses, because a list that is sent replaces the stored one. The change needs an Enterprise Admin API key with `write:claude_tag`.